# Design note: where the MCP Inspector TUI gets its OAuth settings

The TUI, the MCP Inspector's terminal client, draws OAuth configuration from three scopes: the server entry, the installation and the running session.

**Per server.** The catalog is the file that lists servers, and each entry can carry OAuth fields: a static client id and secret, scopes and the enterprise-managed flag. The TUI applies them automatically. Two further entry settings affect the Auth tab. `oauth.revokeOnClear` governs clearing. By default, clearing OAuth state also revokes the grant at the authorization server, provided that server advertises a revocation endpoint, and `oauth.revokeOnClear: false` turns the revocation off. `oauth.dpop` supplies the starting value of the **Use DPoP** toggle.

**Per installation.** Settings for a Client ID Metadata Document (CIMD) or an enterprise identity provider apply to the whole install and are read from `~/.mcp-inspector/storage/client.json`. The web client's **Client Settings** dialog writes that same file. A different file can be chosen with a flag or an environment variable:

```bash
mcp-inspector --tui --catalog mcp.json --client-config ./client.json
MCP_CLIENT_CONFIG_PATH=./client.json mcp-inspector --tui --catalog mcp.json
```

**Per session.** Pressing `x` on the Auth tab flips **Use DPoP** for the selected server. DPoP, defined in RFC 9449, sender-constrains the server's tokens. The change takes effect on the next connect rather than on the current connection, and it ends with the session because the TUI does not write it to the catalog. A new session starts again from whatever `oauth.dpop` says on the entry.